# On-call card: three odd-looking streaming traces from the Anthropic SDK

Use this card when OpenTelemetry spans for streamed Claude responses look wrong. A span is the record of one timed operation, and the Anthropic SDK names the span for a message request `anthropic.messages.create`.

**The span never finishes.** Its end is tied to your code: it closes once the whole stream has been read or the stream has been closed. Look for a path that stops reading early, such as a cancelled request, and close the stream there.

**Your rendering spans sit beside the SDK span.** That placement is expected, because spans started while reading a stream are siblings of the SDK span. Open a span of your own around both the call and the read loop to keep them together.

**Content mode is on, but the response is absent.** Content mode puts prompts and responses in spans, and the default is `metadata_only`. For streams, the response is captured only through these methods:

| SDK | Method |
| --- | --- |
| General form | `messages.stream()` |
| Go | `Messages.NewStreaming()` |
| Java | `messages().createStreaming()` |
| C# | `Messages.CreateStreaming()` |
| PHP | `messages->createStream()` |
| Rust | `create_stream(params).accumulate()` |

**One request shows up twice.** The SDK span and the Claude API span for a request carry an identical name. Compare the span kind or `service.name` to see which is which. If a second library instruments the Anthropic SDK too, disable one of the two. In Python, this silences the SDK's spans for one client:

```python
quiet_client = Anthropic(open_telemetry=False)
```